**A second app needs a second service account**

If you register another OAuth app for Linked billing (Claude Platform, beta), such as a separate app for testing, don't reuse the service account that already operates your first app. Every app requires a billing identity of its own. With the Admin role, create a new service account along with a federation rule for it. Then open the new app in the Claude Console, go to **Client authentication**, choose the account under **Operator service account**, and click **Save**.